**I'm new to Claude Cowork. What files does it need to find cost anomalies, and where will the report end up?**

Gather three files in a single folder: the billing CSV, your mapping of tags to teams, and last month's report. Then open the Claude desktop app and grant Claude access to that folder. A sample layout:

```
Infra / cloud-cost / 2026-04
  aws-cur-2026-04.csv
  tag-team-map.csv
  2026-03-anomaly-report.md
```

Together these supply the baseline to compare against and the ownership map that says which team is responsible for what. The finished anomaly report is written back into the same folder, so you will find it next to your inputs.